**Where does the `cma-sandboxes` chart get its images? I don't see a tag in my settings file.**

You don't need to set one. The `cma-sandboxes` Helm chart, which runs the self-hosted sandboxes of Claude Managed Agents on Kubernetes, uses its own version as the tag of both of its images, the dispatcher's and the sandbox's. The chart's version is the version of the `sandboxes-v<version>` release that published it. Whatever you pass to `--version` at install time therefore also picks the image tag.

By default the cluster pulls both images from:

```
us-docker.pkg.dev/anthropic-public-registry/sandboxes
```

Name a different registry in `image.registry` only when the cluster pulls from a mirror or runs images that you built yourself.